**Already running an identity provider?**

A company that already has an identity provider may want it to determine which of its Claude Managed Agents get access to an MCP server. That is possible as a beta capability. To obtain the integration details, state which provider you use on the request form at https://claude.com/form/workload-authorization-grants, the same form that requests access to workload authorization grants, themselves in beta and available by request.